**Q: If fallback credit drops `cache_creation_input_tokens` by 40,000 on my retry, where did those tokens go? Were they just not cached?**

They moved to another counter. Fallback credit, the Claude Platform beta (`fallback-credit-2026-07-01`) for retrying a refused request on a different model, works by reclassifying tokens in the retry's `usage` object. Whatever comes off `cache_creation_input_tokens` is added to `cache_read_input_tokens`, so your 40,000 appear there and the sum of the two fields is unchanged.

This is purely a billing change. The fallback model, meaning the one you retried on, still writes the prompt to its cache, and your next turn on that model can read from it.